You can get a status bar at the bottom of Claude Code without writing the script or editing settings yourself. Describe the display in plain words, and Claude Code writes a script file into `~/.claude/` and changes your settings for you. File edit prompts may appear along the way and need your approval. The command that does this is `/statusline`; a request for the model name and a context progress bar looks like this:

```text
/statusline show model name and context percentage with a progress bar
```